**Q: Can the cloud add-ons for Claude's Java library be versioned independently? I'd like to bump the main dependency to 3.24.0 and leave the add-on where it is.**

Move them together. A cloud platform artifact of the Anthropic Java SDK is meant to sit beside `anthropic-java` at the same version, so once the main dependency reads `3.24.0`, the add-on must read `3.24.0` as well. The rule covers all five:

- `anthropic-java-vertex`
- `anthropic-java-bedrock`
- `anthropic-java-foundry`
- `anthropic-java-aws`, for Claude Platform on AWS
- `anthropic-java-google-cloud` (beta), for Claude Models on Google Cloud (Anthropic managed)

It applies whether the build is Maven or Gradle, so update both version numbers in the same change.